**Where a run's title and summary text come from**

The model writes the titles and summaries you see on a workflow run and its stages, so a phrase like "change-of-control" from your request may turn up in them. Sometimes the run's title is one the server assigned. In the Claude Managed Agents beta, where a run is one execution of an agent-written multi-agent program, the fields are `name` and `description`. C# and Go code reads them as `Name` and `Description`, next to `Phases`, `ID` and `Result`.